You may want a Claude Tag channel, or a Bundle's attachment to a channel or workspace (a Bundle target), to stay in place after Terraform lets go of it. Destroying the resource won't do that: a destroyed channel resource removes the channel, and a destroyed Bundle target detaches the Bundle. Two methods keep them. Use a `removed` block, or run `terraform state rm` first and delete the resource block afterward. Both apply to the beta Claude Tag API for Claude Enterprise organizations.